A draft wiki entry at a kayak-tour business claims that no file version in its Claude-connected Amazon S3 bucket can ever be erased by a vendor role. The reviewer asks the author to verify this prefix by prefix.

The claim holds only for `slab/`. In customer-owned storage for Enterprise Frontier Safeguards (EFS, in beta), the bucket policy statement `NobodyHardDeletesSlabVersions` blocks permanent version deletes under that prefix, and no similar statement covers the others. The entry should list what Anthropic's roles can do elsewhere:

- The media-erasure role can permanently delete object versions under `media/`.
- The transcripts and review roles can permanently delete Transcripts, Safety Cases, summaries, and Safety Notices.
- Those transcripts and review roles can't permanently delete the team's responses.